The Compliance API Activity Feed is where writes made through the Claude Enterprise Plugins API are logged. Each entry attributes the write to the API key that sent it, shown as an `api_actor` that carries the key's `apikey_` ID. One case is left out: when a write changes no field and no setting, the feed gains no entry, so a successful request does not always have a matching event.